`addopts = "-p tests._alias_httpx"` loads a plugin early enough that `respx` and `pytest-httpx` see requests from the `anthropic` Python SDK 1.x, which uses the `httpx` fork `httpx2`. The plugin makes `import httpx` resolve to `httpx2` before those mocking tools and the test modules load. If `addopts` already has a value, merge the flag in and keep the rest. Equivalent settings in `pytest.ini`, `setup.cfg` or `tox.ini` work the same way.

```python
# tests/_alias_httpx.py
import httpx2

httpx2.alias_httpx()
```

```toml
# pyproject.toml
[tool.pytest.ini_options]
addopts = "-p tests._alias_httpx"
pythonpath = ["."]
```